People who host their own Grafana, or who use any other Grafana with a service-account token, can reach its dashboards, Prometheus, Loki, alerting, incidents and OnCall from Claude. The link is the Grafana MCP server, running in Docker on the local machine. The Claude marketplace offers this as the plugin called Grafana (self-hosted), whose listing is at claude.com/marketplace/plugins/grafana-mcp.